# The loop variable isn't the message

A ferry-timetable checker logs each of Claude's replies while it browses operator sites. After switching streaming on, the developer keeps logging the loop variable and doesn't get the finished replies she wanted.

When the SDK tool runner streams while driving the browser toolset (beta, Python and TypeScript SDKs), iterating it yields streams. Each stream provides its completed message through one call. In Python that call is `get_final_message()`:

```python
runner = client.beta.messages.tool_runner(
    model="claude-opus-5-6",
    max_tokens=1024,
    tools=[browser],
    messages=[{"role": "user", "content": "Open example.com"}],
    stream=True,
    run_tools_eagerly=True,
)
for stream in runner:
    print(stream.get_final_message())
```

Here `browser` is your driver, an instance of a `BetaAbstractBrowserToolset20260801` subclass. TypeScript builds the runner with `client.beta.messages.toolRunner` and `stream: true`, iterates asynchronously, and awaits `finalMessage()`:

```typescript
for await (const stream of runner) {
  console.log(await stream.finalMessage());
}
```